**Our Safety Cases job runs for the very first time tomorrow. What timestamp do I seed it with?**

*There's no previous run, so I have nothing to filter from.*

Seed it with nothing. On the first call to the Safety Cases API (in beta, part of Claude Platform's Compliance API), leave `updated_at[gte]` out. While reading the results, track the largest `updated_at` that you see and store it. Every later run sends that stored value as `updated_at[gte]`, and the request returns Safety Cases that opened, closed, or got a Safety Notice (a message from Anthropic) since that time.

Run the job regularly. Your team has 7 calendar days to notice a Safety Case from Anthropic, investigate it, and respond, so frequent polling leaves more of that time for the investigation.